**Questions and answers: token usage analytics on Google Cloud (Anthropic managed)**

*How is Get Token Usage By Dimension called on Google Cloud (Anthropic managed)?*

The request goes to `claude.googleapis.com`. The URL names the project and the `global` location, then continues with `claudeOrganization/invoke` and the endpoint's path:

```bash
curl -G https://claude.googleapis.com/v1/projects/$ANTHROPIC_GOOGLE_CLOUD_PROJECT/locations/global/claudeOrganization/invoke/v1/organizations/analytics/usage \
    -H 'anthropic-version: 2026-10-21' \
    -H 'anthropic-beta: analytics-usage-cost-2026-08-24' \
    -H "Authorization: Bearer $(gcloud auth application-default print-access-token)" \
    -d 'starting_at=2026-09-01T00:00:00Z'
```

*Where does the Bearer token come from?*

The shell runs `gcloud auth application-default print-access-token` and places its output in the `Authorization` header.

*Is the endpoint generally available?*

It is in beta, and organizations with HIPAA readiness enabled cannot use it. Their requests get a 400 error.

*Which error codes belong to this endpoint specifically?*

There is one: `cmek_key_disabled`, returned with HTTP status 400. Error handling should still cover more than that case, because the general HTTP errors that any method can return also apply here.

*How does a script recognize `cmek_key_disabled`?*

It parses the JSON response body and compares the value at `error.details.error_code` with the string `cmek_key_disabled`. Checking only for status 400 is not enough, since the endpoint uses 400 for other conditions too.

*What limits apply to `starting_at`?*

The value is a timezone-aware RFC 3339 timestamp and is inclusive. It must be no earlier than `2026-01-01T00:00:00Z` and, on the first page, on a UTC day no more than 456 days before the current UTC day.